**Making spreadsheets and documents with Claude from a phone**

A computer is not required to have Claude produce an Excel spreadsheet, a Word document, a PowerPoint presentation or a PDF. The same requests can be made in the mobile apps, because Claude for iOS and Claude for Android both support file creation. The underlying capability is called code execution and file creation, and it covers Claude Mobile alongside the web and Claude Desktop for Free, Pro, Max, Ultra, Team and Enterprise users.